The balance among prompt clarity, output quality and token count is the trade-off involved in tuning a Claude API prompt for latency, the time the model needs to process the prompt and generate output. Fewer tokens make responses faster, but the prompt must still convey its intent and the output must still be good. Finding the right balance might require some experimentation.